When a developer is unsure what an alias is, how a pinned snapshot behaves, or how Claude model IDs work in general, one Claude Platform page addresses those questions. A team working with an identifier like `claude-sonnet-5-5`, which names Claude Sonnet 5.5 on the Claude API, can find the explanation at https://platform.claude.com/docs/en/about-claude/models/model-ids-and-versions, under the title "Model IDs and versioning".